Fixed IAM role names, with `anthropic-efs-ingest` as one example, add a rule to repairs of a customer-owned Amazon S3 bucket in Enterprise Frontier Safeguards (EFS, beta). Restore the same setup that was already in place, by the method that fits how it was built. Don't move it to a different setup file. When you need to check how the roles were defined, refer to the file you deployed.